Typing `ultrathink` in Claude Code's VS Code chat box runs that turn at `xhigh` effort as of version 2.1.316, matching the terminal. To switch the keyword off, the same release provides `CLAUDE_CODE_DISABLE_ULTRATHINK`. Subagents can also be given an effort level of their own, used when nothing else names one rather than inheriting the session's; the environment variable for that, also new in 2.1.316, is `CLAUDE_CODE_SUBAGENT_EFFORT`.